**Worked example: recording who is in a Claude Enterprise group before deleting it**

An administrator plans to retire the Engineering group in Claude Enterprise (claude.ai) and wants a roster first. Deleting a group through the Admin API leaves its people in their organizations, yet strips the permissions that came from the group's attached roles. Any spend limit set on the group also stops covering them. The roster shows who is affected.

`GET /v1/organizations/rbac_groups/{rbac_group_id}/members` supplies it, given an Enterprise Admin API key with the `read:rbac_groups` scope. With the Python SDK:

```python
client = anthropic.Anthropic()

members = client.beta.organization.rbac_groups.members.list(
    "rbac_group_01UvWxYzAbCdEfGhIjKlMn", limit=100
)

for member in members:
    print(f"{member.user_id}: {member.email}")
```

Entries come back oldest first, and the raw response looks like this:

```json
{
  "data": [
    {
      "type": "rbac_group_member",
      "rbac_group_id": "rbac_group_01UvWxYzAbCdEfGhIjKlMn",
      "user_id": "user_01AbCdEfGhIjKlMnOpQrSt",
      "email": "jane@example.com",
      "created_at": "2026-04-07T12:30:00Z"
    }
  ],
  "has_more": false,
  "next_page": null
}
```

Each entry names its type, the group, the user, the email address and a creation time. This response is final because `has_more` is `false`, and the small entry count is not what proves it. The endpoint leaves out anyone who is not a current member of the enterprise's organizations, so a request with `limit=100` can return fewer than 100 entries while `has_more` stays `true`. A client that pages by hand should keep going whenever that flag is set.